# Worked example: reviving a dormant project's Claude model settings

In December 2026, a developer reopens a shelved project that calls the Claude API. Its environment file reads:

```bash
PLANNER_MODEL=claude-opus-4-1-20250805
REVIEWER_MODEL=claude-opus-4-20250514
ARCHIVE_MODEL=claude-3-opus-20240229
DRAFTER_MODEL=claude-sonnet-4-20250514
RESEARCH_MODEL=claude-opus-4-5-20251101
```

Four of the five values name retired models, for which the Messages API returns a 404 `not_found_error`.

**The first three lines.** Claude Opus 4.1 was deprecated on June 5, 2026 and retired on August 5, 2026. Claude Opus 4 was deprecated on April 14, 2026 and retired on June 15, 2026. Claude Opus 3 went earliest, deprecated on June 30, 2025 and retired on January 5, 2026. Anthropic recommends `claude-opus-4-8` for each of them.

**The drafter.** Claude Sonnet 4 was announced alongside Claude Opus 4 on April 14, 2026 and retired with it on June 15, 2026. Its replacement is `claude-sonnet-5-5`.

**The research model.** Claude Opus 4.5 was deprecated on November 23, 2026, so it still answers until its January 22, 2027 retirement on the Claude API. The developer picks the default target, Claude Opus 5.6, and follows the Claude Opus 5.6 migration guide for the list of changes. An organization unable to meet that model's data retention requirement would choose Claude Opus 5.5, where most of the same changes apply, and would consult "What's new in Claude Opus 5.6" for the differences.

```bash
PLANNER_MODEL=claude-opus-4-8
REVIEWER_MODEL=claude-opus-4-8
ARCHIVE_MODEL=claude-opus-4-8
DRAFTER_MODEL=claude-sonnet-5-5
RESEARCH_MODEL=claude-opus-5-6
```

The developer then tests each component thoroughly against its new model.